Call-center agents at a broadband provider read suggested replies from a sidebar while a customer waits on the line. The suggestions are too long to skim. The developer dialed Claude Opus 5 down from `high` to `low` effort and found the text was often no shorter.

That result is expected. On Claude Opus 5, the effort parameter governs how much the model thinks, not how long the visible answer is, so changing it does not reliably shorten responses. Length is set through the prompt. The fix is to state the limit in words and choose effort separately, based on cost, speed and quality. With the Python SDK:

```python
response = client.messages.create(
    model="claude-opus-5",
    max_tokens=4096,
    messages=[{
        "role": "user",
        "content": "In two sentences at most, suggest a reply for a customer whose router keeps rebooting.",
    }],
    output_config={"effort": "medium"},
)
```